The ticket on a karaoke bar's backlog reads "find out what opt-in flag we need". The bar's song-suggestion bot should start steering groups toward closing numbers near the end of the night, through an operator instruction added mid-chat, and the developer assumes this needs special access.

Mid-conversation system messages need no beta header in the Claude API TypeScript SDK. They are `role: "system"` entries appended to `messages`, and the request goes through the regular `client.messages.create`:

```typescript
const response = await client.messages.create({
  model: MODEL_ID, // must support mid-conversation system messages
  max_tokens: 16000,
  messages: [
    ...history,
    { role: "user", content: userMessage },
    { role: "system", content: "Last call - suggest only group finales." },
  ],
});
```

Availability depends on the model. An unsupported model returns a 400 with `role 'system' is not supported on this model`, so the ticket's real question is which model the bot uses.